**Usage reporting in the Zoom plugin for Claude**

Anthropic's knowledge-work-plugins repository on GitHub contains a partner-built Zoom plugin, a Claude plugin for planning, building and debugging Zoom integrations. Among the use cases in the plugin's general skill is one titled "Usage Reporting & Analytics". It explains how to call Zoom's reporting APIs to track meeting usage and participant statistics and to generate analytics for billing, compliance or business intelligence. The primary skill it calls for is zoom-rest-api.

The guide sorts Zoom's reports into four types. Daily usage reports give meetings per day and minutes used. Meeting details reports give the participant list with join and leave times. Webinar reports hold attendee, Q&A and poll data. Billing reports give usage for billing purposes.

Two prerequisites are listed: an admin or owner account and the `report:read` scope. The example requests carry an access token in an `Authorization: Bearer {accessToken}` header.

The first quick-start request asks for the daily usage report, which takes `year` and `month` as query parameters. This call covers January 2024:

```bash
curl -X GET "https://api.zoom.us/v2/report/daily?year=2024&month=1" \
  -H "Authorization: Bearer {accessToken}"
```

According to the guide, the response includes a `dates[]` array along with `total_meeting_minutes`, `total_meetings` and `total_participants`.